**Starting Claude Code offline or ahead of the VPN**

Launching Claude Code with no network, before your VPN is up, or behind a proxy that disrupts requests can stop it from retrieving your organization's policy. A slow link may have the same effect while the first request has not yet finished. If the machine holds no saved copy of that policy either, Claude Code cannot confirm that remote access to the local session is permitted, so Remote Control remains off. The message for this state is "Couldn't verify your organization's policy for remote control".